**Q: Infor M3 search gave about 30 rows and no warning. I suspect that's a cap and not our full data. True?**

According to the data-consolidate skill in Claude for Manufacturing, your suspicion is well founded: an Infor M3 search stops at about 30 rows without saying so. A result of that size may therefore be cut short. The skill's remedy is to have Claude pull M3 data in slices, continuing until one slice returns fewer rows than that limit. The procedure follows the plugin's `shared/erp-connectors.md`, which the skill says to read before an M3 pull.